An internal dashboard for a language-learning app has a "Test connection" button beside each stored credential. It works for the OAuth entries, yet it shows a `400` for the newest one, which lets the tutoring agent reach a lesson-content MCP server.

The new entry is a `wag` credential, used by workload authorization grants (beta) in self-hosted Claude Managed Agents. The button calls the validation endpoint for OAuth credentials, which cannot test a `wag` credential and answers with a `400` error. The status therefore says nothing about whether the grant works.

The developer can hide the button for `wag` entries and test through sessions instead. The first such test starts a session with only that vault, asks for an MCP tool, and looks for an `agent.mcp_tool_result` event carrying the tool's answer. The no-vault and refusal tests come after it.